# Design note: what Chat's restrictions in Claude Desktop on 3P cover

Chat in Claude Desktop on third-party (3P) is the conversational surface in which Claude gets a deliberately small set of tools. An administrator assessing it should separate three questions.

**Where are the limits enforced?** The app enforces them on Claude, not only in the UI. Folder access shows the pattern in two layers. First, Claude has no tool for requesting a folder, because that tool is removed from Chat. Second, the app refuses to grant a folder to a Chat conversation even if the grant is requested through internal interfaces. The supported way to expose a folder is for the user to add it to a project, which gives Claude read-only access.

**Whom do the limits bind?** They bind Claude. A plugin that the conversation loads is in a different position: its hooks and mods run on the device as the user, and some of Chat's restrictions therefore don't apply to it. An assessment of what a chat can do on a machine has to include the plugins that it loads.

**What do the limits say about data leaving the device?** Advanced file analysis, which lets Claude run code against files, executes in an isolated local VM. That describes where code runs, not where file content ends up. Content handled by the analysis leaves the device by the same routes as everything else in the conversation. Whatever Claude reads joins the conversation, and the conversation goes to the inference provider that the administrator configured.